**Decision guide: `date` or `starting_date` for plugin analytics**

`GET /v1/organizations/analytics/plugins`, the Claude API's beta endpoint for an organization's plugin installs and invocations, offers two ways to choose a period. They are alternatives: send `date` or `starting_date`, not both. Either one is a UTC date in YYYY-MM-DD form that can go back no further than 2026-01-01.

**Choose `date` when the question is about one day.** It returns usage for that UTC day alone. Expect roughly a 1-day lag before data is available, with variation by query, and expect possible revisions of a few percent in the days that follow. Asking for a day that is too recent produces an error that states the latest day available.

**Choose `starting_date` when the question is about a period.** This turns on range-rollup mode, which works like the one on the `/skills` endpoint and returns a single row per entity for the entire range. The start day is included. The optional `ending_date` marks the end and is excluded, is valid only alongside `starting_date`, and can be neither later than today nor more than 366 days past the start. Leaving it out means today, and that value is fixed when the first page is served, then reused for every later page of the sequence.

**Prefer the rollup to adding up daily distinct counts.** Someone active on both Monday and Tuesday would be counted twice in a sum of daily user counts. Rollup mode sums addable counters across days but never sums a distinct count where double-counting could result. Each such field has its own treatment: recomputed exactly over the window, approximate with typical error under 2%, null, or a per-day sum for creation-event counts, which is exact because their daily values cannot overlap.